**A teammate's Claude sign-in fails during testing**

Your colleague tries your product's Claude sign-in button and can't get in. Open the OAuth app in the Claude Console and read **Who can link** on its **Settings** tab. If the value is **Test users only**, the remedy is to enter your colleague's email address in the **Test users** list. This applies to signing in with Claude, a beta service, including tests of sign-up from your connector.